# Questions and answers: turning off and uninstalling plugins in Claude Code for VS Code

**Where are plugins managed in the Claude Code VS Code extension?**
In the plugins dialog, which opens when you type `/plugins` in the prompt box.

**Which sessions does a change affect?**
The changes you make in the dialog apply to the sessions that are open in that VS Code window.

**How is a plugin turned off without uninstalling it?**
Go to the **Plugins** tab of the dialog and use the toggle on the plugin's row.

**Why does the toggle sometimes ask a question first?**
The extension asks when the project's shared `.claude/settings.json` is what turns the plugin on. It then offers two choices. **Disable for me** turns the plugin off only for you. **Disable for everyone** changes the shared `.claude/settings.json` file itself.

**Which of the two fits a developer who doesn't want a plugin that the team uses?**
**Disable for me**, because its effect is limited to that developer. **Disable for everyone** fits the case where the project should stop enabling the plugin.

**Where is the uninstall control?**
That depends on the extension's **New Look** setting. With the setting on, select **More actions > Uninstall** on the plugin's row. With the setting off, click the trash icon on the row.

**What does the uninstall apply to?**
It removes the plugin from the scope shown on its row. The scope is the level at which the plugin was installed, such as user or project, so read it before you uninstall.